**Claude in Slack says my request "needs usage credits that aren't available." What are those, and can I sort it out myself?**

This needs an admin. Claude Tag posts "This request needs usage credits that aren't available and I couldn't finish this turn" when your organization's usage credit balance can't cover the request. The turn stopped, but the session is still there.

An admin enables or purchases usage credits in claude.ai for the organization. That admin is whoever manages your organization's Claude account at claude.ai, often a different person from your Slack administrator. If you don't know who it is, ask whoever set Claude up in your workspace. After the credits are in place, mention Claude in the same thread to retry.